After a dropped connection killed an overnight job, Hana started writing a wrapper that catches failures from the Claude Messages API, sleeps for a while and tries again. She was also planning to parse response headers to work out how long to wait after being rate limited.

The Anthropic Python SDK already does this work. It retries automatically on connection errors and on 408, 409, 429 and ≥500 responses, using exponential backoff, meaning that the wait grows between attempts. It also honors the `Retry-After` header that the API sends on rate-limit responses. The default is 2 retries, adjustable with `max_retries` on the client:

```python
client = anthropic.Anthropic(max_retries=20)
```

One case falls outside this mechanism. Exhausting a server-tool rate limit appears as a tool-result error inside a response that returned HTTP 200, so client retries don't help there.